**Code review: a script that polls the Claude for Government Compliance API**

The script under review builds this query string for each request to the Compliance API, the Claude for Government interface that returns activity events:

```
order=ascending&after_id=<event id>
```

**Comment 1: the `order` value is rejected.** The Compliance API used to ignore `order`, so this mistake was harmless. Release 2026.11.19.1 made the API honor the parameter, as a breaking change, and any value other than `asc` or `desc` returns a `400`. The author wants events oldest first, so the fix is:

```
order=asc&after_id=<event id>
```

With `order=asc`, `after_id` pages toward newer events, which is the direction this script intends.

**Comment 2: the missing start time is acceptable.** The request has no lower time bound. Release 2026.11.19.1 dropped that requirement, and a request without one covers the 30 days that the API serves.

**Comment 3: the key check is fragile.** The script validates its API key against a hard-coded prefix. In release 2026.11.10.2 the organization admin portal's **Compliance API** page became **Admin API keys**. Existing keys kept working, but keys created on that page start with a different prefix, so the check will refuse a newly created key.

**Comment 4: the parser drops key details.** Release 2026.11.10.2 added `scopes` to the `api_key.created` activity, and that field says what the key can read. It also added `api_key_id`, `name`, and `partial_key_hint` to `api_key.revoked`, which identify the revoked key. The parser should keep `reason` and `detail` as well: when Anthropic revokes a key, `reason` is `anthropic_revoke` and `detail` gives the explanation.